A screenwriter's research assistant jumps from 1920s train fares to submarine slang within a single conversation. A companion agent only reformats scripts. Their developer needs opposite levels of internet access for the two.

Claude Managed Agents offers two network policies for an environment, the reusable container template behind a session. `unrestricted` grants full egress, with one exception: a general safety blocklist still applies, so it is not access to absolutely everything. It suits the researcher, whose destinations cannot be predicted, and it does not limit `web_search` or `web_fetch`.

`limited` blocks egress until access is opted into through `allowed_hosts`, `allow_package_managers` or `allow_mcp_servers`. It suits the formatter, which can start closed with `"networking": {"type": "limited"}`. Because that job does not need the web, its two web tools should also be set to `enabled: false`.